**Questions about retiring an agent in Claude Managed Agents**

*Is there a way to delete an agent?*

No. An agent in Claude Managed Agents is a persisted, versioned configuration object (model, system prompt, tools, MCP servers, skills), and the API offers five operations on it: `POST /v1/agents` creates one, `GET /v1/agents` lists them, `GET /v1/agents/{id}` fetches one, `POST /v1/agents/{id}` updates it, and `POST /v1/agents/{id}/archive` archives it. Delete is absent from that set.

*Can archive serve as a temporary off switch?*

It cannot, because no unarchive call exists. Archiving turns the agent read-only for good. Sessions that already exist keep running, but a new session can no longer reference the agent. With no `delete` available, archive is the last state in an agent's lifecycle, and a production agent should never be archived as routine cleanup.

*The newest system prompt made the agent worse. Should the agent be archived and rebuilt?*

Pinning is the tool for this case. Each update that changes an agent creates a new immutable version, numbered with an integer, and a session can name the version it wants. In the Python SDK:

```python
session = client.beta.sessions.create(
    agent={"type": "agent", "id": agent.id, "version": 3},
    environment_id=environment_id,
)
```

Here 3 stands for the last version known to work well.

*Why did new sessions pick up the bad prompt in the first place?*

The calling code most likely passed the ID as a plain string, which selects the agent's latest version at the time the session is created:

```python
session = client.beta.sessions.create(
    agent=agent.id,
    environment_id=environment_id,
)
```

Once a corrected version is published, the string form can be used again to follow the latest configuration.